**What does "append-only" buy me with Claude's preserved thinking, and why do people bring up betas whenever it's mentioned?**

Preserved thinking checks that the conversation before a replayed thinking block is unchanged, so a change made by adding to the history is safe where rewriting earlier content is an edit. Certain changes have no such append-only form in the base API. Two newer betas add one: on-demand compaction (`compact-2026-09-04`) and tool definitions placed inside a message (`inline-tools-2026-09-15`).

Availability varies by platform, and for compaction by model too. When the beta you need is missing, two approaches remain for that change. One is to measure and decide, weighing what the edit costs you. The other is to freeze and replay, resending the content as it was first sent.